The `system` and `tools` of a conversation's last successful request are the versions to keep sending to that conversation after a harness ships new ones. New versions belong in new Claude conversations only. Preserved thinking requires the conversation before a replayed `thinking` block to be unchanged, and the newest thinking was produced after the last successful version. For that reason, reverting a running conversation to some earlier `system` or `tools` makes its newest thinking invalid.